A university housing office is porting its end-of-term cleanup from Python to Go, while a partner campus runs the same routine in Java and PHP. Each version removes a maintenance-vendor login that Claude used from Slack and records which one is gone. The Python attribute name doesn't carry over.

These logins are credentials in a Claude Tag Bundle, a holder of secrets for outside services, and they are deleted through the Claude Tag API (beta, Claude Enterprise organizations only). The delete response holds the deleted credential's ID, under a name that varies by SDK language:

| Where | Field name |
| --- | --- |
| Delete response, Python | `bundle_credential_id` |
| Java | `bundleCredentialId` |
| PHP | `bundleCredentialID` |
| C#, Go | `BundleCredentialID` |

The Go port reads `BundleCredentialID`. Java and PHP differ only in the last letter's case: `Id` in Java, `ID` in PHP. A deletion is permanent, and read-only credentials are deleted in claude.ai.